A retired bookkeeper likes the idea of asking Claude to find a coffee grinder, but she worries that a casual remark in the chat could trigger a purchase before she has seen the total. The Shopping by Supraise plugin, which lets Claude shop across major US retailers, does not work that way. According to its marketplace listing, "Nothing is bought inside Claude." She always reviews the purchase and pays on supraise.com. Only after that does Supraise place the order with the retailer. Claude's part is finding and showing products in the conversation, while her review and payment happen on the Supraise site.